Boot fittings at a ski rental shop get booked through an assistant built on the Claude API. After saving an appointment, the developer has two identifiers on hand: `evt_123` from the calendar system, and one that arrived in Claude's response. She needs to know which one tells Claude what the result belongs to.

The identifier from Claude's response does that job. Each `tool_use` block, the content block through which Claude requests a tool call, contains the tool `name`, the structured `input` and a unique `id`. The `tool_result` block that reports the outcome must repeat that `id` in `tool_use_id`. The calendar's own event number travels inside the result's `content`.

In Python, with `tool_use` being the block from the response:

```python
import json

result_block = {
    "type": "tool_result",
    "tool_use_id": tool_use.id,
    "content": json.dumps({"event_id": "evt_123", "status": "created"}),
}
```